The Zoom Meeting SDK Linux reference is a file in the partner-built Zoom plugin, a Claude plugin for planning, building and debugging Zoom integrations that lives in the anthropics/knowledge-work-plugins repository on GitHub. Under a heading called "Authentication Requirements (2026 Update)", it carries a notice marked important: "Beginning **March 2, 2026**, apps joining meetings outside their account must be authorized." The condition in that rule is the account boundary, since it covers an app entering a meeting that falls outside the app's own account.